A dynamic workflow, a script that Claude writes and the Claude Code runtime executes, scales to dozens to hundreds of agents per run. Subagents in the Claude Agent SDK handle a few delegated tasks per turn, and a single agent is bounded by one context window. The workflow runtime has limits of its own: up to 16 agents at once (fewer on machines with limited CPU cores) and 1,000 agents per run. It requires Claude Code v2.1.154 or later.